**Q: Are the version and beta headers mandatory when removing a federation rule from a workspace?**

No, both are optional. The Claude API's beta Remove Federation Rule Workspace endpoint, `DELETE /v1/organizations/federation_rules/{federation_rule_id}/workspaces/{workspace_id}`, disables a workload identity federation rule for one workspace and accepts two optional headers. `anthropic-version` is a string, and `anthropic-beta` is an array of `AnthropicBeta` values. In curl, the version header looks like this:

```bash
-H 'anthropic-version: 2026-10-21'
```

Authentication is a separate matter and is not optional. The request must carry an OAuth access token with the `org:admin` scope, and Admin API keys are not accepted.